A solo founder wants to show her cofounder what an account settings page could look like before writing any code. She has been sketching boxes on paper and photographing them.

In Claude Code, the bundled `/design [brief]` skill drafts UI mockups, screen flows, landing pages, or posters. It lays them out as artboards on one canvas and publishes the result as a Claude Design artifact. The brief is the text after the command:

```
/design a settings screen for a mobile banking app
```

Three conditions must hold: Claude Code v2.1.265 or later, a session where artifacts are available, and an account where the Design template is available. Someone using Claude Desktop on a third-party provider faces separate requirements.